A `<kb>` tag is a way to lay out a knowledge base inside a prompt to Claude so that answers are grounded in it. Each record is an `<entry>` with three children: `<id>`, `<title>` and `<content>`. Here is one entry from an IT support prompt.

```xml
<kb>
  <entry>
    <id>1</id>
    <title>Reset Active Directory password</title>
    <content>1. Go to password.ourcompany.com
2. Enter your username
3. Click "Forgot Password"
4. Follow email instructions</content>
  </entry>
</kb>
```